Noah copied a line from a sample program into library code in anthropics/anthropic-sdk-csharp, and a reviewer marked it Important. The same line had drawn no comment in the sample, which puzzled him.

```csharp
var message = await client.Messages.Create(parameters);
```

Location explains the difference. The repository's REVIEW.md reports as Important an `await` with no `.ConfigureAwait(false)` in a library project under `src/`. The rule leaves out three things: `await foreach`, the test project `src/Anthropic.Tests`, and `examples/`. In `examples/` the line above is not reported, while in a library project under `src/` it is.

Noah appends the call to satisfy the rule:

```csharp
var message = await client.Messages.Create(parameters).ConfigureAwait(false);
```